# Incident review: a nightly Activity Feed job that began returning 400

**Background.** A team on Claude Platform on AWS ran a nightly job that called `GET /v1/compliance/activities` to collect Access Transparency events. These `anthropic_access` events record each covered view of the team's data by someone at Anthropic.

**What happened.** On Monday the job failed with a 400 error:

```
Compliance API is not enabled for this organization
```

That message means the Compliance API is off. It had been switched off the previous Friday.

**Fix.** The job's IAM principal held `aws-external-anthropic:ListComplianceActivities`, the action for reading the feed. Enabling the API requires a different one, `aws-external-anthropic:UpdateComplianceSettings` on `Resource: "*"`. An administrator whose principal had the `AnthropicFullAccess` policy, which includes that action, opened the Compliance page of the Claude Console (platform.claude.com/data-controls/compliance) and switched on the **Compliance API** toggle. The team waited about 1 minute and reran the request.

**Confirmation.** The rerun returned a list. A list of any length, even zero, indicates that the Compliance API is on. Because an event can take up to 2 business days to appear, the team scheduled a second read for later that week.

**What was kept and what was lost.**

| Record from Friday to Monday | Outcome |
| --- | --- |
| Access Transparency events | Anthropic kept recording them; they were unreadable while the API was off and readable afterward |
| The organization's other activity | Never recorded, and not recoverable |